**Q: One memory store, several kinds of Managed Agents sessions. Can I tell the agent to use it differently in each without editing the store's description?**

Yes, through the optional `instructions` field on the `memory_store` entry in the session's `resources` array. In Claude Managed Agents (memory stores are in beta), the `name` and `description` belong to the store itself, while `instructions` carries guidance specific to one session about how the agent should use that store. The agent sees it alongside the store's `name` and `description`. A typical value is "User preferences and project context. Check before starting any task." The field is capped at 4,096 characters, and you supply it when the session is created.